**Stray page numbers in extracted contract text**

*New to this. My PDF text has lone page numbers and big gaps everywhere. How do I tidy it in Python before sending it to Claude?*

Anthropic's legal summarization guide extracts the text with `pypdf` and cleans it with two regular expressions:

```python
import re
import pypdf

def get_llm_text(pdf_file):
    reader = pypdf.PdfReader(pdf_file)
    text = "\n".join([page.extract_text() for page in reader.pages])
    text = re.sub(r"\n\s*\d+\s*\n", "\n", text)  # page numbers
    text = re.sub(r"\s+", " ", text)  # extra whitespace
    return text
```

Each page's `extract_text()` output is joined with newlines. The first substitution drops numbers that sit alone between newlines, and the second collapses every run of whitespace into one space. Keep that order: the page-number pattern matches on newlines, which the whitespace step removes.